**What exactly has to be in place for the HIPAA configuration to bring Claude Code under our Anthropic BAA?**

With a Business Associate Agreement (BAA) executed with Anthropic, the HIPAA configuration depends on these conditions:

- **Sessions:** they are local sessions, either in the Claude Code CLI or in the Code tab of Claude Desktop.
- **Account:** Claude Code is used with a Claude for Enterprise account.
- **Organization setting:** HIPAA is enabled for the organization.
- **Configuration:** the unified HIPAA configuration is applied, or the organization has the earlier configuration for Claude Code (local mode) and Cowork (local mode).

Either configuration works for local sessions. Cloud sessions and Remote Control have a stricter rule: the BAA covers them only after the unified HIPAA configuration is applied and an Owner has the feature turned on.